The `span.outcome_evaluation_*` events report grading activity for an outcome, which in Claude Managed Agents (beta) is a task the agent revises until it meets a rubric, reaches `max_iterations` or is interrupted. The family has three members: `span.outcome_evaluation_start`, `span.outcome_evaluation_ongoing` and `span.outcome_evaluation_end`. All three are delivered on the standard session event stream, reachable through `sessions.events.stream` and `sessions.events.list`, where they sit alongside the usual `agent.*` and `session.*` events.